A developer at a print-on-demand poster shop is writing a runbook for retiring the install credentials of a Claude Enterprise MCP tunnel. The draft has a single line: "cancel it."

Revoking a setup token leaves in place any certificate authority (CA) that the token added, so the runbook needs three steps, done once for each token:

1. If the token isn't revoked yet, an Owner revokes it under **Setup tokens** on the tunnel's page.
2. The developer prints the CA fingerprint of each install of the tunnel.
3. The Owner compares those fingerprints with **Certificates** on the tunnel's page.

A forward proxy's CA isn't expected to be among them. For a tunnel that never had a setup token created, the three steps are skipped.